**commerce-builder**

commerce-builder is the Claude Code plugin included in the anthropics/commerce-agents repository, the public reference for commerce agents on Claude. Its files are in `plugins/commerce-builder/`, and it consists of six skills and four commands. The file `.claude-plugin/marketplace.json` points at the plugin. The repository's CLAUDE.md names commerce-builder plugin users among the readers it is written for.